**What to send back after an extraction call: nothing**

Oluwaseun is coding a service that sorts customer reviews for a restaurant chain. He defined a tool for Claude on Amazon Bedrock whose inputs are the fields he wants from each review. Claude called it, and now he is stuck wondering what function to run and what message to send next.

When a tool exists only to extract structured data, the exchange is already finished. His server sends a prompt that asks Claude to analyze the review and call the specific tool, along with the tool's schema. Claude responds with a tool use message, the reply in which it calls the tool, and that message contains the extracted JSON as the call's arguments.

Oluwaseun's application takes that data and ends the conversation. No follow-up message to Claude is needed.